While wiring up a lookup script, an IT administrator named Gareth puts a document's filename at the end of the URL, expecting the Claude API to find the project document by name. He isn't sure what else the address is supposed to contain.

The Get project document metadata compliance endpoint identifies a document by ID. It takes one path parameter, `document_id`, a string holding the document's tagged ID. A tagged ID for a project document looks like `claude_proj_doc_abc123`. The value goes between `documents/` and `/metadata` in `GET /v1/compliance/apps/projects/documents/{document_id}/metadata`:

```bash
curl https://api.anthropic.com/v1/compliance/apps/projects/documents/claude_proj_doc_abc123/metadata \
    -H 'anthropic-version: 2026-10-21' \
    -H "Authorization: Bearer $ANTHROPIC_COMPLIANCE_API_KEY"
```

The filename that Gareth started with is part of the output. It comes back in the response's `filename` field.